**When does the design-space-explore skill in Claude for Manufacturing check whether my CAD model can actually be varied?**

It checks before it generates any design variants. Anthropic's Claude for Manufacturing plugin includes a skill called design-space-explore, and that skill runs a step named the "parametric check" ahead of generation, not after it. The ordering matters because everything else in the skill assumes the CAD model can do what it is about to be asked to do. The parametric check is the step that finds out whether that assumption holds, so it comes first. Claude for Manufacturing is published in the anthropics/claude-plugins-official repository as a reference implementation that is not actively maintained.